Dmitri administers Slack for a small game studio. The backend team plans to have Claude report on server health in their alerts channel, and they ask him whether anything must be set up first or whether typing a request is enough.

One thing is required. Watching monitors and alerts with Claude Tag depends on the channel having a Monitoring connection. Datadog, Sentry and PagerDuty are examples. Claude uses this connection to read dashboards and alert state, which is the material for both scheduled dashboard checks and alert investigations.

Dmitri can check the channel by posting:

```text
@Claude what can you access from this channel?
```

If Monitoring is missing, an admin can add the connection. After that, the backend team pastes its prompts in the channel that receives the alerts.